At least 3–5 rows per column, or 10% of rows if that is larger, is the size of the random sample used to verify quotes in a review table. For each sampled row, the underlying document is opened again at the cell's `location`, and the stored `quote` is matched against it character-for-character. This applies to `verbatim` columns and to the supporting quotes on all other columns. The procedure is set out in the normalization step of `/tabular-review`, a skill in the corporate-legal plugin from anthropics/claude-for-legal.